**Servers came up fine after our release, then something broke an hour later. In self-hosted Claude Managed Agents, is that a migration log problem?**

Probably not, judging by the timing. Self-hosted Claude Managed Agents gives you two logs, and they divide at the moment the servers start. The migration log belongs to the database schema change, which runs ahead of server startup. Whatever happens from then on goes to the server log. A failure an hour after a clean start falls in the server log's territory, so read that one. Turn to the migration log when your question is about the schema change itself, for example when an upgrade stalls before any server has come up.